**Running only organization-deployed hooks over SSH**

An administrator may want Claude Code to run the organization's own hooks and no others when people connect to a remote machine through a Claude Desktop SSH session. Claude Code in such a session reads the remote machine's managed settings, so the restriction goes there. The key that does this is `allowManagedHooksOnly`, with the value `true`. Once it is in place, start a new session.